A total of 287,247 installs was shown on the Claude marketplace listing of a plugin that includes the claude-md-improver skill and the /revise-claude-md command. The first of these audits CLAUDE.md files and the second captures learnings at the end of a session. The plugin to which that count belonged is CLAUDE.md Management.